**My understanding is that the Zoom plugin's degradation pattern drops optional steps silently when the token can't cover them, so nothing shows up afterward. Is that how it works?**

The step is skipped, but the skip is not silent. The pattern is `executeWithDegradation`, a sample for your own backend in the authorization-patterns reference of the partner-built Zoom plugin for Claude. When the token lacks scopes for an optional operation, one marked `required: false`, the function logs a warning and adds a record to the results:

```javascript
console.warn(`Skipping ${op.name}: insufficient permissions`);
results.push({
  name: op.name,
  skipped: true,
  reason: 'insufficient_permissions',
  required_scopes: op.requiredScopes
});
continue;
```

It then continues with the rest of the chain instead of failing. The returned results show which step was skipped, the reason, and the scopes that the step needed.